**Q: I keep hearing about an "Inspector V2" in MCP circles. Is that just a point release of the current inspector?**

No, it is a rebuild. Inspector V2 is a new web-based inspector for the Model Context Protocol (MCP), redesigned from the ground up with two stated goals: maintainability and reliability. It is being built by the Inspector V2 Working Group, a Working Group of the MCP community whose charter was adopted on 2026-04-11. The work happens in the `modelcontextprotocol/inspector` repository, and the group's scope also includes deprecating the existing Inspector on `main` and moving it to a `v1.x` maintenance branch.